Plan mode in Claude Code, reached by pressing Shift+Tab until it appears, has Claude propose what it intends to change and modifies nothing until the user approves. Combined with normal diff review, it means that nothing is applied that the engineer has not inspected, which is the same standard as any pull request. The Claude Code champion kit offers this to engineers who do not trust AI with production code, and it agrees with them that no change should land unread.